**Moving a half-finished conversation off your machine**

Two hours into a Claude Code session in his terminal, Dmitri, a game tools programmer, needs to shut down his workstation. He searches for a flag that would lift the running conversation into the cloud and finds none.

No such flag exists, because session handoff from the Claude Code CLI is one-way. The `--teleport` flag pulls a cloud session into the terminal, but an existing terminal session can't be pushed to the cloud. Running `--cloud` with a task description creates a new cloud session for the current repository rather than moving the one he has open.

The Desktop app does offer the other direction. For a local session in its Code tab, Dmitri can select **Continue in cloud** in the session menu to send that session to the cloud.